An inventory controller needs to know how many suspect shafts are still in the building and where they sit. This morning's data has no stock sheet in it, and a colleague suggests recording none on hand.

When building a containment plan, the `ncr-writeup` skill in Anthropic's Claude for Manufacturing plugin tells Claude to read the `inventory` tab before the ERP. That tab shows on-hand quantity by part and location, and its rows are where the skill looks for parts at a cell or machine (`wip_at_machine`) and in a warehouse or cage (`finished_goods`). The skill also warns: "A missing tab is not zero on hand." The colleague's suggestion therefore does not fit, because the absent tab gives the controller no grounds for reporting that the plant holds none.